**New to the Anthropic Rust crate here. Where do the basic tunnel calls live, and can I change a tunnel after I make it?**

Tunnels are a beta resource in the Anthropic Rust SDK (anthropic-sdk-rust), so you reach them through `client.beta().tunnels()`. Four methods manage the tunnel itself:

- `create(TunnelCreateParams)` sends `POST /v1/tunnels`.
- `retrieve(TunnelRetrieveParams)` sends `GET /v1/tunnels/{tunnel_id}`.
- `list(TunnelListParams)` sends `GET /v1/tunnels`.
- `archive(TunnelArchiveParams)` sends `POST /v1/tunnels/{tunnel_id}/archive`.

You await each call to get its result. `list` gives you `Page<BetaTunnel>`, while `create`, `retrieve` and `archive` each give you one `BetaTunnel`.

As for changing a tunnel, `client.beta().tunnels()` has no update method, and it has no delete method either. When you are done with a tunnel, `archive` is the call that the SDK provides.